The import job of a scholarship-matching site marks any batch result that didn't end normally as failed and reruns it from the beginning. The hardest web research questions keep landing in that pile, each with `stop_reason: "pause_turn"`.

These results are paused and can be resumed. In batch processing on the Claude API, server tools such as web search run in an agentic loop with a per-turn iteration limit, higher than the one for synchronous requests. Reaching the limit ends the response with `pause_turn`. To continue, submit a follow-up request that carries the returned content as the assistant message. In Python, with `response` holding the paused message:

```python
messages = [
    {"role": "user", "content": "Find current deadlines for this scholarship"},
    {"role": "assistant", "content": response.content},
]
```

If the request enables Resumable Messages, which are in beta, continue in a later batch and send the resumption token along with the paused content.